A wealth adviser has a client who asks what will actually make a company bigger, by how much and by when. A long list of vague tailwinds gives her nothing to repeat.

Reports assembled with the initiating-coverage skill, from the equity-research plugin in Anthropic's financial-services repository, are meant to include a Key Growth Drivers section. Phase C of Task 5 (Report Assembly) tells Claude to add it as a level 2 heading within Financial Analysis and to write 800-1,200 words of new text. The section covers 3-5 key drivers, each with specific quantified opportunities. It includes timelines and milestones, and it references specific data from the financial model built in Task 2, which ties the drivers to the forecast figures in the same report.